**`cost.requests` and when it is `null`**

`requests` in the `cost` object carries no number once a query to `GET /v1/organizations/analytics/cost` includes `group_by[]=cost_type` or `group_by[]=token_type`. Either dimension is enough to make the field `null` on every row of the response. This is expected behavior of Claude Platform's Usage and Cost Analytics API (beta), and a row then looks like this, with `group` abbreviated and the dates omitted:

```json
{
  "group": {
    "cost_type": "tokens",
    "token_type": "cache_read_input_tokens"
  },
  "cost": {
    "currency": "USD",
    "amount": "41280.000000",
    "list_amount": "51600.000000",
    "requests": null
  }
}
```